Skipping per-file review had a visible cost in the one run that tried it, according to the Claude Code Migration Kit: the very class of failure that review is meant to catch showed up at the compile step. The kit adds that adversarial review at three earlier stages (map, inventory and bakeoff) produced Run 1's catches. On this evidence `prompts/04-translation-kickoff.md` defends spending four agents on every file, calling that "the multiplier and the product".